Getting schema-conformant responses from Claude Haiku 4.5, Claude Opus 4.5, or Claude Sonnet 4.5 on the Claude API has taken no beta header since January 29, 2026, the day structured outputs left beta there. Earlier integrations worked differently. When the feature first appeared in beta on November 14, 2025, it was available for Claude Opus 4.1 and Claude Sonnet 4.5, and developers turned it on by sending the header `structured-outputs-2025-11-13`.